**What's the proper procedure for taking away an agent's grant-based MCP access?**

For workload authorization grants (beta) on self-hosted Claude Managed Agents, follow four steps while leaving the `wag` credential and its vault untouched:

1. Take the MCP server's entries and toolsets off the agent, and off every subagent listed by any version of that agent.
2. Ask for the authorization server to refuse the agent and those subagents, and to revoke their tokens.
3. Restart your servers.
4. For any other vault credential covering that MCP server, revoke it where it was issued.

In step 1, check older agent versions too, since a subagent counts if any version lists it.